Anthropic's tool runner, the beta SDK helper that executes tools when Claude calls them and tracks conversation state, is absent from the Rust SDK. It ships in the Claude API SDKs for Python, TypeScript, C#, Go, Java, PHP and Ruby. Rust developers use the manual tool-use loop in its place, handling tool calls, tool results and conversation management in their own code.